A founder building a real-time interview-practice coach wants quicker replies and needs to budget for them before picking a model. Claude's fast mode, requested with `speed: "fast"` in the Messages API, supplies up to 2.5x higher output tokens per second at these USD prices per million tokens (MTok):

| Model | Input | Output |
| --- | --- | --- |
| Claude Fable 5.2 | $16 | $80 |
| Claude Mythos 5.2 | $16 | $80 |
| Claude Opus 5.6 | $8 | $40 |
| Claude Opus 5.5 | $8 | $40 |
| Claude Opus 5 | $10 | $50 |

One million input tokens plus one million output tokens on Claude Opus 5.5 costs $48. Availability varies: Claude Opus 5 is in research preview, and Claude Opus 5.6 has fast mode only on the two Google Cloud offerings. On Claude Models on Google Cloud (Google managed), Google Cloud sets the prices.